**Finding the right version when letting Claude run Python**

A developer who wants Claude to run its own Python through the Messages API has to state which version of the tool to use. The safe way is to open the Tool reference, which lists the current versions, and copy the value shown there. The version is written as a date suffix, such as `20260120` in this Python example:

```python
TOOLS = [{"type": "code_execution_20260120", "name": "code_execution"}]
```

That suffix belongs to the `type` field of the code execution tool's entry.